# The Zoom Video SDK Lifecycle on iOS: From Token to Local Media

The Zoom plugin is a partner-built Claude plugin for planning, building and debugging Zoom integrations, kept in Anthropic's knowledge-work-plugins repository on GitHub. Its Video SDK skill includes a page titled "iOS Lifecycle Workflow," which describes the life of an iOS app built on the Zoom Video SDK as seven stages in a fixed order: request token, SDK init, register delegates, join session, start/stop local media, render remote state from events, and leave and cleanup.

The first three stages are preparation, and all of them come before the app enters a session. According to the guide, the app begins by requesting a token from its backend. It then initializes the Video SDK and attaches its delegates, the objects through which the app receives callbacks from the SDK. The guide's numbered operational sequence combines initialization and delegate attachment in one step, although its list of stages counts them as two.

Joining is the fourth stage. The guide names two values that the app supplies when it joins: a session name, also called a topic, and a display name.

The fifth stage carries a timing condition. Local media, meaning the media on the app's own side of the session, is started after the join success callback, the notification that the join has succeeded. Asking to join is therefore not the trigger for starting media. An app that follows the guide sends its join request, waits for the success callback, and starts local media once that callback has fired.